**Can I tell from the Claude API when a federation rule was changed and who changed it?**

The rule object has timestamp and actor fields for that. In the example response for the List Federation Rules endpoint (`GET /v1/organizations/federation_rules`, beta organization API), a rule includes three pairs: `created_at` with `created_by_actor_id`, `updated_at` with `updated_by_actor_id`, and `archived_at` with `archived_by_actor_id`. Timestamps in that example look like `"2024-10-30T23:58:27.427722Z"`.

If the archived rules are the ones you want to inspect, add `include_archived=true` to the request, because the endpoint excludes archived federation rules by default.